Several teams at a logistics company have asked for a tool that lets them make their own apps by describing them, and they have settled on Lovable. The procurement lead now has two questions: where to buy it, and whether the company's existing commitment with Anthropic can be put toward it.

Both are answered in Lovable's listing. Lovable, an app building platform powered by Claude, is available through the Claude Marketplace. An organization that has an existing Anthropic commitment can apply that commitment to the purchase there. The condition is that the commitment already exists, which is the case for this company. As a next step, the listing invites buyers to contact the team to find the right path for their organization, so the procurement lead would begin with that conversation.